**What Continue locks in the EFS Connect storage dialog**

**Continue** in the Claude Console's **Connect storage** dialog fixes three values for a Google Cloud bucket in Enterprise Frontier Safeguards (EFS, beta): the project number, the bucket name and the region. Before clicking it, enter the project's number or check the one filled in, type a new bucket name that's unlikely to be in use, and under **Google Cloud region** keep `us-east5` or select another region. Afterward, the only way to change any of them is to delete the storage destination, which is Anthropic's record of your bucket, and connect it again.